# Reply to a colleague who wanted to reuse the old install's folder for an MCP tunnel change

Hi Tomasz,

You asked whether you can switch our Claude Enterprise MCP tunnel to the new certificate option from the directory where the current Helm install lives, still under the name `mcp-tunnel`. Please don't, and here is the reasoning.

The change works by replacement. We bring up a second install that uses the new option, and it takes over from the running one. For a while both are connected, and a request can land on either of them, so the old install is still serving real traffic while you work.

Working in the old directory risks overwriting the first install's files. Create a new directory and choose another install name, then use that name in every step and command for the second install. We need the original name and directory later, because removing the first install is done with its own name and from its own directory.

On sizing, both installs count toward the tunnel limits while they overlap. Ours is a default Helm install, which runs two tunnel clients (a client is a pod or a host), and the tunnel should have at most three in total. Set `gateway.replicaCount` to `1` for the second install.

You also suggested running only the certificate-related parts of the setup. Run all of the Helm setup, start to end, as another install of an existing tunnel, with the new certificate option and that replica count. A Docker Compose replacement would go through its whole setup in the same way.

Thanks,
Ines